A karaoke app is moving its scheduled jobs to a new server, and the migration checklist asks which files must come along. For the job that verifies the Access Transparency transparency log on Claude Platform (beta), the answer is the file named by `--state`.

```bash
axt-verify --org 25f6429a-3293-49bf-afed-cb312911554b \
  --state /var/lib/axt-verify/25f6429a-3293-49bf-afed-cb312911554b.state \
  run
```

That file links one `axt-verify run` to the next. Each run proves that the log is an append-only extension of the checkpoint (the signed summary of all entries) that the previous run saved. It also compares every event it verified before, when it reads that event again, against what it recorded then. When it finishes, it writes the new checkpoint and its progress back to the file, and the next run starts there.

Check release versions during the move too: an earlier `axt-verify` release should not be given a state file that a newer release has saved.